Some Workload Identity Federation (WIF) federation rules on Claude Platform can be created or edited only in the Claude Console, not by an OAuth caller of the Admin API. A rule scoped to `org:admin` is one, and a rule scoped to `workspace:manage_tunnels` is another. The deciding field is `oauth_scope`: API callers with OAuth tokens are limited to the two values `workspace:developer` and `workspace:inference`.